A postdoc likes her cell-discovery idea but has learned that its riskiest steps would not read out for two years or more. She wants to rescue it rather than drop it.

The risk assessment skill in Anthropic's bio-research plugin shows how a similar project was repaired. Its example is single-cell RNA-seq (scRNA-seq) on enteroendocrine cells, with risk scored from 1 (very likely) to 5 (very unlikely). Three mitigations were applied. Reframing the project to study known but poorly characterized cells lowered risk from 5 to 3, since new cell types may not exist. Switching from intestine to liver, where easier genetic manipulation options exist, shortened the validation timeline from 30 to 18 months. Adding spatial transcriptomics supplied an earlier validation checkpoint at 16 months.

The postdoc can try the same three moves: reframe the question, change the system, and add a complementary approach.